**When I compare tours I usually end up with a pile of browser tabs. Am I right that the Viator app for Claude is meant to avoid that?**

That matches what Viator says about it. According to its listing in the Claude marketplace, each result from the Viator app focuses on practical details, so that you can compare experiences "without jumping between pages or tabs". The results come from a natural-language search of Viator's catalog of tours, attractions and experiences. Before comparing, you can narrow them by destination, dates, price range and categories, which leaves the options that fit your plans and budget. The claim about easier comparison is Viator's own description of its app.